Claude Managed Agents is an Anthropic product that lets startups create their own production agents. The agents can be built with MCP (Model Context Protocol), code execution, and tool use. Anthropic says that teams can go from prototype to deployed agents in days. The product is one of three that Anthropic features for startups on its Claude Startups page, alongside the Claude API and Claude Code.